`customer_type` takes one of two values in the Claude Code Analytics API, `api` or `subscription`, and gives the type of customer account. Neither value widens what this Admin API covers: every record describes usage authenticated against your Claude Console organization. When someone signs in to Claude Code with a Claude subscription plan such as Pro, Max, Team or Enterprise, that usage is attributed to their claude.ai organization and is not returned.